# Decision guide: choosing where a Claude Code session executes

Claude Code can do its work in several places, and the choice changes which data goes where.

**Choose local Claude Code when the work should run on your own machine.** The program runs locally, yet it still uses the network to interact with the language model. All user prompts and model outputs cross that connection, encrypted with TLS 1.2+. Most popular VPNs and LLM proxies work with it.

**Choose Remote Control when execution should stay on your machine but you want the conversation on other devices.** Because everything executes on your machine, the local data flow applies. There is one addition: for as long as the session is connected, Anthropic's servers also hold the transcript in order to sync the conversation across devices.

**Choose a cloud session when the work should run away from your machine.** Its shell commands and file edits happen in Anthropic-managed virtual machines by default. In remote Claude Code, Claude reaches only the repository where you started the session, so connecting further repositories does not lead Claude to access them until you start a session in them.

**Choose a self-hosted environment when cloud sessions should run on your organization's infrastructure.** Sessions that the organization routes there run on infrastructure it controls. Some data still goes to Anthropic in this arrangement.

| Option | Where execution happens |
| - | - |
| Local Claude Code | Your machine |
| Remote Control | Your machine |
| Cloud session (default) | Anthropic-managed virtual machine |
| Cloud session in a self-hosted environment | Your organization's infrastructure |